Clicking a URI in a Zoom Phone integration and seeing nothing happen points to a short list of causes. The platform or the client's state may be unsupported, or the URI may use the wrong scheme. Developers can find this diagnosis in step 7, the decision tree, of the Zoom Phone 5-Minute Preflight Runbook, which sits in the phone skill of the Zoom plugin for Claude.